The "Always allow" button, labeled per server as in "Always allow FactSet tools", appears on a connector's approval card in the Claude for Microsoft 365 add-in. The add-in asks the member before each tool call unless the member selects this button, and the choice covers all of that MCP server's tools. No setting in the Enterprise Admin Console removes the button. To keep a server's tools from members, the admin withholds the server, either from everyone or from a group.